An IT administrator named Omar gets a question from a warehouse team lead. The lead wants to connect the company's HR system to Claude and asks whose permissions Claude would be using: his own, or some separate account set up for the tool.

For BambooHR, the answer is the account of the person who connected. The BambooHR listing in the Claude marketplace states: "Every request runs as the BambooHR user who connected and operates under that account's access." If the team lead makes the connection, then each employee lookup, report, time off request or goal update that Claude performs runs as him, with the access his BambooHR account has. Omar can therefore answer the question by looking at what the team lead's BambooHR account is allowed to do.